# How to enable the Compliance API with curl

These steps turn on the Compliance API for an organization through the Claude API. They use Update Compliance Settings, a beta endpoint at `POST /v1/organizations/compliance_settings`.

**1. Put the API key in the environment.** The command below reads it from `ANTHROPIC_API_KEY` and sends it as a bearer token in the `Authorization` header.

**2. Send the request with `state` set to `enabled`.**

```bash
curl https://api.anthropic.com/v1/organizations/compliance_settings \
    -H 'Content-Type: application/json' \
    -H 'anthropic-version: 2026-10-21' \
    -H "Authorization: Bearer $ANTHROPIC_API_KEY" \
    -d '{
          "state": {
            "type": "enabled"
          }
        }'
```

The endpoint has two optional headers. The first is `anthropic-version`, a string, which this command sets to `2026-10-21`. The second is `anthropic-beta`, an array of AnthropicBeta values, which this command leaves out.

**3. Read the response.** Success is HTTP 200 with a `BetaComplianceSettings` object in the body, such as this one:

```json
{
  "state": {
    "type": "enabled"
  },
  "type": "compliance_settings",
  "access_transparency": {
    "type": "disabled"
  }
}
```

The body contains more than one `type` field, so check the right one. The value under `state` reports on the Compliance API, and here it reads `enabled`. The `disabled` value in this example sits under `access_transparency`, a separate field, and the top-level `type` is `compliance_settings`.

**4. Know what has changed.** Enabling has two effects: the Compliance API is now on, and organization activity events begin to be captured.